The GL Reconciler managed-agent template is a Claude Managed Agent template in Anthropic's GitHub repository anthropics/financial-services, kept in the directory `managed-agent-cookbooks/gl-reconciler`. Given a trade date and a set of asset classes, it finds breaks, meaning items where the general ledger (GL) and the subledger disagree. It then traces the root cause of those breaks and produces an exception report that goes to a controller for sign-off.